**Allowlisting single sign-on for Claude Code**

Organizations whose developers sign in to Claude Code through single sign-on (SSO) have to let the sign-in browser reach two hosts, `sso.claude.com` and `api.workos.com`. A third depends on the identity provider: look at its SSO settings for Claude, and if the redirect URI or Assertion Consumer Service (ACS) URL points to `auth.workos.com`, allow that host as well. Configuring or managing SSO or SCIM provisioning from the organization settings on claude.ai opens browser pages on a fourth host, `setup.workos.com`.